Calling `archive` with an agent ID on `client.beta().agents()` archives that agent in Claude Managed Agents, using Anthropic's Java SDK. An agent here is the stored, versioned object that carries a model, a system prompt and tools. The ID is the only argument. The returned object exposes `archivedAt()`, whose result is an optional value rather than the time itself, so the code unwraps it before printing:

```java
var archived = client.beta().agents().archive(agent.id());
System.out.println("Archived at: " + archived.archivedAt().orElseThrow());
```

The call sits in the SDK's beta namespace.